Deleted files, stolen data and financial transactions are outcomes Anthropic says an attacker can trigger in a browser-using AI while the user remains unaware. The method is to conceal instructions in a website, email or document, for instance invisible text reading "disregard previous instructions and do [malicious action] instead". Anthropic compared this to the phishing attempts people meet in their inboxes when it piloted Claude in Chrome in August 2025. The technique is called a prompt injection attack.